**`oauth-wag+jwt` and RFC 7523**

`oauth-wag+jwt` is the `typ` header value of a workload authorization grant, taken from the Workload Authorization Grant draft specification. Such a grant is a JSON Web Token (JWT) that a self-hosted Claude Managed Agents deployment signs. The deployment sends it to an OAuth authorization server under the JWT bearer grant type of RFC 7523, along with the `resource` and `scope` parameters, and receives an access token in return. The authorization server checks the `typ` header on each request.